**Question:** Final vs Accepted on MCP SEPs: what's the actual difference?

**Answer:** The reference implementation separates them. A Specification Enhancement Proposal (SEP) is how major changes to the Model Context Protocol (MCP) are proposed, and a SEP marked Final has been finalized with its reference implementation complete. One marked Accepted has been accepted, but its reference implementation is still awaited. If you want to know whether that implementation is done, check for Final. As an illustration, SEP-2575, "Make MCP Stateless", is a Standards Track SEP with the Final status, while SEP-3398, "Release Cycle Updates", is listed as Accepted.